**`tools` in `anthropic_beta_bedrock_agent`**

`tools` is the list of tool configurations available to an agent, with every default filled in. It is a read-only attribute of `anthropic_beta_bedrock_agent`, the data source in the Anthropic Terraform provider that represents a Managed Agents agent on Amazon Bedrock. Its nested schema contains four read-only attributes:

```
tools.agent_toolset_20260401
tools.custom
tools.mcp_toolset
tools.memory_toolset_20261030
```

Two of the names, `agent_toolset_20260401` and `memory_toolset_20261030`, end in a numeric suffix that is part of the attribute name.